# Decision guide: which StockPilot report is being requested?

The StockPilot inventory agent, from Anthropic's Code with Claude 2026 workshop materials, has a skill named `weekly-report`. Its frontmatter describes it as the structure and data sources for the weekly inventory report and says to load it when the task is "weekly report", "Monday report" or "summarize inventory status". Inside, the skill sorts requests into four cadences (the schedule a report belongs to) by their trigger phrasing. When a request doesn't state its cadence, the skill tells Claude to infer it from the wording.

**Does the request say "run the check" or "the sweep"?** That is the Daily report. Produce a low-stock list that shows the action taken for each SKU, and finish with one summary notification. Start from the weekly format, remove Open POs and Forecast Risk, and put the actions taken first.

**Does it say "the report" or "weekly review"?** That is the Weekly report, which belongs to Monday. For each warehouse, give the top concerns, the open purchase orders (POs) that are aging past their lead time, and the SKUs that have been below their reorder point for more than 5 business days.

**Does it say "supplier review"?** That is the Monthly report. It has two subjects: suppliers whose on-time rate slipped, and SKUs whose primary supplier may need changing.

**Is it anything else?** Treat it as Ad hoc, and limit the answer to what was asked.